tl;dv, a meeting intelligence platform, was able to embed AI-generated insights in more sophisticated user interfaces, including graphs and dashboards. The Claude case study on tl;dv attributes this to the quality and consistency of Claude's output. Aranzazu del Castillo Figueruelo, Designer and Researcher at tl;dv, said that interfaces of this kind require the AI to deliver consistent, well-formatted results, and that Anthropic was the only AI that satisfied tl;dv's requirements.